**Reading an agent's execution principal from a response**

When a response from the beta Claude Managed Agents API reports the execution principal for an agent's runs, the value comes in one of two types. The service account case is `BetaManagedAgentsServiceAccountExecutionIdentity`, and the AWS role case is `BetaManagedAgentsAWSRoleExecutionIdentity`. Together they form the response type `BetaManagedAgentsExecutionIdentity`, which is distinct from the parameter type `BetaManagedAgentsExecutionIdentityParams`.